**I remember Claude Code showing an MCP timeout in milliseconds when my laptop slept mid-connection. Now it talks about sleep and clocks. Did the wording change?**

It did, in v2.1.307. Earlier versions showed a timeout message such as:

```text
MCP server "<name>" connection timed out after <N>ms
```

From v2.1.307, when an MCP server connection times out and Claude Code finds that the system clock jumped forward during the attempt, it shows this:

```text
MCP server "<name>" connection timed out. Your computer went to sleep or its clock changed while connecting.
```

To recover, connect to the server again while keeping the computer awake.